**Q: I assumed the agent in riv2025-long-horizon-coding-agent-demo is either running or stopped. Is there more to it than that?**

There is more. The agent in this archived re:Invent 2025 demo is modeled as a state machine with five states:

- `continuous`
- `run_once`
- `run_cleanup`
- `pause`
- `terminated`

The state is managed through a file named `agent_state.json`. Two functions in `claude_code.py`, the agent session manager, handle the transitions between states: `read_agent_state()` and `write_agent_state()`. The repository also includes `state_management.txt`, a reference document for the agent state machine.